Deep reasoning, long-horizon and agentic tasks, and test-time compute scaling are the strengths of one Opus model built for enterprise work and complex agentic coding. Code already on Claude Opus 4.8 can adopt it as a drop-in, keeping the feature set and the $5 / $25 per MTok (million tokens) price while gaining a step-change in ability. The highest-capability tier is still the Fable family, where Claude Fable 5.1 costs twice as much. The model in question is Claude Opus 5.